**My manager wants the hidden-comment block gone today and says to clear the attestation. Will that work?**

It will end the refusal, at a price your manager should hear first. On the Security posture page in claude.ai, clearing an attestation whose comment your organization cannot see deletes that hidden comment, and the deletion cannot be undone. Clearing also ends the attestation if it is still in effect.

Don't count on the dialog to raise the alarm. The page asks you to confirm, but for this message the confirmation normally does not mention the comment at all, so the loss goes unannounced. Contact your Anthropic account team before you clear.